**I applied `claude-runner-default-deny`. That finishes the Kubernetes policy work for my Claude Code runners, right?**

Two checks remain for self-hosted runners using the Agent Proxy (public beta). First, extend the policy check in your `spawn-runner` hook, which exits with a retryable status when a policy is missing. Add `claude-runner-default-deny` after the existing policy name:

```bash
timeout 10 kubectl -n claude-runners get networkpolicy claude-runner-egress claude-runner-default-deny >/dev/null || { echo 'egress policy check failed or timed out' >&2; exit 1; }
```

Second, confirm that no other policy allows these pods more, since policies add up. Include your network plugin's own policies and cluster-wide policies in that review. This step applies only in Kubernetes.